An organization that processes protected health information (PHI) doesn't get Enterprise Frontier Safeguards (EFS) on Claude Platform, so an admin in that position needs somewhere else to continue. With no alternative on offer, the instruction is to stop and take the matter to the account team. If a different organization for customer use does get created or linked, the rest of the setup moves there. Creating or linking it happens in the Verification Portal at portal.anthropic.com.